**Q: We have a single plant. Does Claude for Manufacturing still create a per-site block for us? I think I saw one called `(default)`.**

It does. The plugin's `onboarding` skill gives a single-site plant one site block named `(default)`, so that adding a second site later changes nothing about how the first is read. A multi-site plant is configured per site, with shared values inherited. The skill warns that getting this wrong means one plant's shift boundary is silently applied to another. The rules for site inheritance are in `reference/config-profile.md`, along with the storage schema.